Marisol runs a flower shop and asked Claude to make her a bouquet pricing calculator. To keep it handy, she chose "Add to Dock" in her browser, but what she got behaves like a link and can't show a notification or reach her files.

The feature she wants is Install as app, a beta feature of Claude Desktop. It installs an artifact that Claude made as an app on a Mac, Windows, or Linux computer, so people can build and share custom apps. The app has its own window and icon, opens like any other app, and can interact with the operating system when Marisol explicitly allows it.

The browser options "Add to Dock," "Add browser shortcut," and "Add to Home Screen" only add a shortcut, without those desktop features. Installed apps aren't available on web or mobile, so her phone can't run one.